The production notes in `skill.md`, the setup guide for the Linear × Claude Managed Agents bridge in `anthropics/claude-quickstarts`, recommend four changes. Replace ngrok with a real deploy such as Cloudflare Workers or Fly; nothing else changes. For multi-instance deploys, move the in-memory `seenEventIds` Set and the pending OAuth `state` map to Redis or a database. Replace `.linear-tokens.json` with a real secret store, since the owner-only (`0600`), atomically replaced file is enough for a laptop and not for a server. Narrow the Anthropic endpoint's event subscription to exactly what is handled.